**Q: If I run asset-comps from anthropics/life-sciences on a gout drug, the competitive map should come out arranged by line of therapy. Is that right?**

Yes. The synthesis phase (Phase 3) of asset-comps tells Claude to organize by line of therapy for chronic diseases where treatment escalates, and it names gout and RA as examples. Competitors are arranged in the order 1L → 2L → 3L → Pipeline, that is, first-line, second-line and third-line treatments followed by programs in development. The reason given is that this layout shows the treatment ladder and where the subject asset, the drug the map is built around, fits on it.